Forty rent-roll jobs run at once in a property-management app, each asking Claude to write `summary.csv`. Worried about overwrites, the developer adds a random prefix to every file name. Jobs in separate containers don't need it. Each container of Claude's code execution tool is fully isolated from other containers and from the host system, and a request sent without the `container` parameter gets a new one. Only jobs that pass the same container ID share files.

Two further boundaries shape the design. File access is limited to the container's workspace directory, so Claude's code can't open paths on the app's own servers. The container is also scoped to the request's Claude Platform workspace, in the same way as the Files API.